**MCP tunnel pod shows `CreateContainerConfigError` or `Init:0/1`**

*First time running a Claude Enterprise MCP tunnel on Helm. My rollout hangs. A new pod showed `CreateContainerConfigError`, and on another attempt one sat at `Init:0/1`. What do I look at?*

Each status sends you to a Secret, though a different one in each case.

For `CreateContainerConfigError`, inspect the `tunnel.connectTokenSecret` value. It has to name a Secret, and that Secret has to contain a key called `connect-token`.

For `Init:0/1`, look at the Secret that holds the server certificate. If that Secret is absent, or one of its keys is, you have two ways forward: run setup again, or create `tunnel-tls` again. Act promptly, because old pods serve only until they restart.